A log line reading "0" for the very first grading pass is correct behavior in Claude Managed Agents, which is in beta. Evaluations of an outcome (an end result that a grader checks against a rubric) are counted by revisions, starting from zero. After the agent revises its work once, the grader's next look is labeled `1`. The number comes from the `iteration` field, present on the `span.outcome_evaluation_start`, `span.outcome_evaluation_ongoing` and `span.outcome_evaluation_end` events.